**Git Bash auto-detection skips project-local `git`**

Git Bash auto-detection in Claude Code on Windows includes a step that follows the `git` on your `PATH`. That step skips a `git` sitting in the folder you launched Claude Code from. It also skips one below that folder whose path contains `node_modules` or a virtual-environment folder such as `.venv` or `env`. For example, `C:\dev\env\myproject\Git` is skipped when you launch from `C:\dev\env\myproject`. The rule stops Claude Code from running an executable a project placed there. If your real Git lives in such a spot, point `CLAUDE_CODE_GIT_BASH_PATH` at it.